**How do I remove a webhook endpoint from my organization through the Claude API? I only need the route.**

Send a `DELETE` request to `/v1/organizations/webhooks/{webhook_endpoint_id}`. That route is the Claude API's Delete Organization Webhook Endpoint method, and it deletes the organization webhook endpoint whose ID you put in place of `{webhook_endpoint_id}`.

A few conditions come with it. The feature is in beta, so each call needs the header `anthropic-beta: webhooks-2026-10-07`. Anthropic also has to have turned organization webhook endpoints on for your organization. If either condition is unmet, the response is `404`. Organizations with HIPAA readiness enabled can't use organization webhook endpoints at all.